# Questions and answers on missing settings in Claude for Manufacturing

**What decides how a skill behaves when setup is incomplete?**
Claude for Manufacturing, a plugin in Anthropic's `claude-plugins-official` repository, keeps a degradation map in its config profile. Every row pairs a config item with its consuming skills and their behavior when it is absent, which is always to state the limit and never to guess. All twelve skills are built against the map, and onboarding step 11 generates the gaps list from it.

**When does a skill carry on with a default?**
Requests for quote go stale after 5 business days, labelled *default, not plant-set*. `ncr-writeup` and `root-cause-capa` use full detail when report depth is unset. A neutral structure replaces missing templates, flagged as not the plant's controlled format, and canonical names replace missing vocabulary, flagged as canonical. Without machining data, `quote-build` and `rfq-to-quote` compute hours from a drawing on library defaults, ranked first-principles and labelled "library defaults, not plant data", and they name any assumed setup or tool-change figure in every variance it drives.

**When does a skill ask?**
`data-consolidate` and `daily-production-report` ask once per run for a missing export folder path, producing an export request specification if none exists. Without a file inventory, they identify exports by header signature and ask for confirmation of each. With no sites configured, skills assume a single site and ask before applying a site-scoped value.

**When does a skill decline?**
Without source clocks, `root-cause-capa` and `daily-production-report` refuse to correlate across sources and report the alignment gap. Without a shift pattern and day boundary, the first cannot run shift-clustering and leaves cross-midnight attribution unresolved, and the second reports output without availability and says why.

**Do missing connectors stop work?**
Each skill takes its file-only path and names its file-sourced inputs. Unreviewed systems stay on exports, listed as "connector options not reviewed".